**Changing web domain lists partway through a multiagent session**

*Q: If I update the tools on an idle multiagent session, which agents see the new domain lists, and when?*

In Claude Managed Agents, updating an idle session's tools changes the coordinator's `allowed_domains` / `blocked_domains` for `web_search` and `web_fetch`. The change reaches every thread from that thread's next turn, because roster agents are always bound by the coordinator's current lists.

What the update leaves alone is each roster agent's own lists, which remain as they were defined at session create. Allow-lists intersect and block-lists union, so adding a host to the coordinator's block-list closes it for all threads. Adding a host to the coordinator's allow-list won't open it for a roster agent whose own allow-list excludes that host.